**Troubleshooting workflow improvement planning in Claude.ai**

These entries cover a nonprofit that has Claude build a planning template, fills it out, and returns it for a solution.

**The template feels generic.**
Check whether Claude received any files about your actual processes. Upload them with the request, for instance a volunteer intake form or a monthly donor report process as PDFs, so that Claude works from real context.

**The solution doesn't match your scale.**
Look for answers like "monthly reports." Replace them with frequency and volume: a 15-page donor report due by the 5th of each month, about 8 hours of the development director's time, data drawn from 3 different spreadsheets.

**The recommendations miss the real bottleneck.**
A complaint such as "takes forever" isn't helpful. Describe the broken step candidly, as in manually copying 200 donor records from Salesforce into Excel and then reformatting each one, which hands Claude a specific inefficiency.

**The proposed workflow relies on manual file exports.**
MCP connections let Claude design workflows that reach your systems directly. When the process involves Google Drive data, Gmail coordination, or Google Calendar checks, turn on those connections before starting on solutions. Browse the MCP directory for connections to nonprofit tools.

**The plan is too demanding for your team.**
Tell Claude your limits and ask for an adjustment:

```
We can only use free tools, we don't have technical expertise on staff,
and I need this to work for someone with limited AI experience. Can you
simplify this and make it more accessible?
```